`/effort` in Claude Code shows the current effort level, which is the reasoning level in use, and you can raise it for hard debugging or design work. Default effort levels differ from one model to another. For that reason, check the level with `/effort` before assuming that the session is running below the maximum.